# How to Start Building an eve Agent with Claude and Vercel

Vercel's Claude Marketplace listing describes eve as "the open source framework for building frontier agents in plain English and TypeScript." The steps below combine eve with two Vercel primitives, the listing's word for Vercel components that can be plugged in to Claude.

**1. Add eve.** Run this command to start building with Claude:

```
npx skills add vercel/eve
```

**2. Build the agent with Claude.** With eve, agents are built in plain English and TypeScript. Vercel presents its product as suited to anyone from a person with an idea to a professional developer.

**3. Run generated code in Vercel Sandbox.** For code that Claude writes, the listing points to Vercel Sandbox, saying it gives users the confidence to run Claude-generated code quickly and securely.

**4. Reach models through Vercel AI Gateway.** A single API key for the gateway opens access to hundreds of models, Fable, Opus, and Sonnet among them. Vercel's listing states that the gateway includes automatic failover and charges no extra fees.

**5. Ship with Vercel.** According to the listing, eve agents go to production in seconds with Vercel.

These steps reflect the arrangement Vercel describes for its product as a whole. The building is done with Claude, while Vercel is responsible for deployment, security, governance, and global delivery.